Organization sync is the claude.ai feature that distributes an organization's plugins from a Git repository. On a Team or Enterprise plan, it sets a visibility rule for the marketplace repository, which is the repository holding `.claude-plugin/marketplace.json`: when that repository is hosted on github.com or gitlab.com, it must be private or internal. Syncing from gitlab.com also needs a GitLab configuration, which is in public beta.